# Handoff template: asking an Owner to add connectors for an MCP tunnel

In Claude Enterprise, the engineer deploys the MCP tunnel stack, while an Owner (Owner or Primary Owner) does the steps in claude.ai. Every MCP server behind the tunnel needs one custom connector, so the engineer sends one request per server. When the deployment is another install of a tunnel that already exists, servers that already have a connector are left out.

Build the URL first. It joins three parts: the route name, the tunnel domain from the tunnel's page, and the server's path. Route `docs`, domain `abc123.tunnel.anthropic.com` and path `/mcp` produce the URL below.

> **Connector URL:** `https://docs.abc123.tunnel.anthropic.com/mcp`
> **Authentication settings to choose:** (filled in by the engineer)
> **OAuth client ID:** (if there is one)
>
> 1. In claude.ai, open **Organization settings > Connectors** and click **Add** or **Add connector**.
> 2. Select the custom connector option. Pick **Web** if the dialog asks for a type.
> 3. Enter the URL, check or enter the name, and choose the authentication settings above.
> 4. Keep **Tunnel OAuth configuration** off, then click **Add**.

This template covers the standard flow. If the server's OAuth authorization server is inside your network, or its source-IP allowlist blocks Anthropic, work out which OAuth case applies before sending the request, because some cases replace these steps.

Once the Owner finishes, a member of the organization tests the result:

> Find the new connector in your connector settings in claude.ai, click **Connect** to sign in, and then ask Claude to use one of the connector's tools. Tell me as soon as the call runs.

The prompt reply matters because the engineer reads the `mcp-proxy` log within 2 minutes of the call.